`CacheControlEphemeral` is the type for choosing a prompt cache TTL (time to live) in the Claude API's Rust SDK, the beta `anthropic` crate. Create it with `new()` and call its `ttl` setter with `CacheControlEphemeralTtl::OneHour` to get a 1-hour TTL. The resulting value is passed as the cache control, in the place where `CacheControl::ephemeral()` would otherwise go.

```rust
let params = params.cache_control(
    CacheControlEphemeral::new().ttl(CacheControlEphemeralTtl::OneHour),
);
```